Wei builds internal tools for a company that uses Claude through Google Cloud. He has two tasks in his Python sprint: expose the data settings that Google manages for each project and user, and show review cases with their notices in an admin panel. His Anthropic Python SDK, version 2.13.0, has nothing for either.

Version 2.14.0 of the Anthropic Python SDK, released on 2026-11-24, added what both tasks need. It added Google-managed data controls for Google Cloud projects and Google-managed data controls for user profiles. It also added support for compliance review cases, notices and items. Wei's 2.13.0 was released one day earlier, on 2026-11-23, so he should upgrade to 2.14.0 or later before starting either task.